SSE, short for Server-Sent Events, is a Model Context Protocol (MCP) server type that Claude Code plugins can use. The quick reference in plugin-dev's mcp-integration skill lists HTTP as its transport, names hosted services and cloud APIs as what it is best for, and gives OAuth as its authentication method. The skill's configuration for it looks like this:

```json
{
  "hosted-service": {
    "type": "sse",
    "url": "https://mcp.example.com/sse"
  }
}
```